One product serves dozens of independent wineries, each uploading its blending notes and price sheets for Claude to answer questions about. To keep customers apart, the developer has been adding the winery's name to the front of every filename.

A naming convention isolates nothing in the Claude Files API, because any API key with access to a workspace can access every file in it. The workspace is the isolation boundary. For a multitenant application, where many customers (tenants) share one product, the design to use is a separate workspace per tenant, which gives each winery's data hard isolation from all the others.

Two platforms need a check first. On Claude Platform on AWS and on Claude Models on Google Cloud (Anthropic managed), the cloud provider's IAM controls access to workspaces, so the developer should learn how access works there before relying on workspaces to separate wineries.